Data security and governance are addressed in one Claude marketplace listing through a simple arrangement: the permissions and controls that exist on the Epiq Access platform are also the ones used when that platform is reached from Claude. This claim belongs to the listing itself, which is the page on claude.com for the plugin named Epiq Access.